**One scan, two tiers, two answers (Python)**

How large an image is after Claude resizes it, padding excluded, depends on the model's resolution tier, so identify the tier first. Standard-tier limits are 1568 for both edge and visual tokens; high-resolution-tier limits are 2576 px and 4784 tokens. A 1075×1520 scan shrinks under the first pair and is left alone under the second. Anthropic's reference `resized_size` assumes the standard tier unless you override `max_edge` and `max_tokens`.

```python
import math


def count_image_tokens(width: int, height: int) -> int:
    return math.ceil(width / 28) * math.ceil(height / 28)


def resized_size(
    width: int,
    height: int,
    max_edge: int = 1568,
    max_tokens: int = 1568,
) -> tuple[int, int]:
    def fits(w: int, h: int) -> bool:
        return (
            math.ceil(w / 28) * 28 <= max_edge
            and math.ceil(h / 28) * 28 <= max_edge
            and count_image_tokens(w, h) <= max_tokens
        )

    if fits(width, height):
        return (width, height)
    if height > width:
        resized_h, resized_w = resized_size(height, width, max_edge, max_tokens)
        return (resized_w, resized_h)

    aspect_ratio = width / height
    lo, hi = 1, width
    while lo + 1 < hi:
        mid = (lo + hi) // 2
        if fits(mid, max(round(mid / aspect_ratio), 1)):
            lo = mid
        else:
            hi = mid
    return (lo, max(round(lo / aspect_ratio), 1))


print(resized_size(1075, 1520))  # (924, 1307)
print(resized_size(1075, 1520, max_edge=2576, max_tokens=4784))  # (1075, 1520)
```